**My helper prints valid settings JSON and exits 0. Claude Code shows no error, but none of my rules apply. What am I missing?**

Most likely the wrapper. A Claude Code `policyHelper` has to nest its settings under a `managedSettings` key:

```json
{
  "managedSettings": {
    "permissions": { "deny": ["Read(//etc/secrets/**)"] }
  }
}
```

If you print a bare settings object, with `permissions` at the top level, it still parses, but `managedSettings` is undefined. Nothing is applied and Claude Code reports no error, which is why the mistake is easy to miss.

The same goes for any envelope that omits `managedSettings`: when the helper exits `0`, it contributes no managed settings, and your other managed sources apply as usual.